Anyone who wants further detail about the Lua Language Server has two places to look: the documentation at https://luals.github.io/ and the project's GitHub repository at https://github.com/LuaLS/lua-language-server. Both addresses are recommended for more information by the README of lua-lsp, the Claude Code plugin that Anthropic keeps at `plugins/lua-lsp` in anthropics/claude-plugins-official and that provides code intelligence and diagnostics for Lua.